A nonprofit director named Helen is the Primary Owner of her organization's Claude Team plan. Before a staff reorganization she wants a full copy of the organization's conversations and user records, but she doesn't know where the control lives.

She needs Claude's organization data export, which Primary Owners of Team and Enterprise plans can start from the Claude web app or Claude Desktop. The path takes four steps:

1. Click your initials in the lower left corner of your account.
2. Select "Organization settings" from the menu.
3. Click "Data and privacy" to open that section.
4. Click the "Export Data" button.

The page is also reachable directly at https://claude.ai/admin-settings/data-privacy-controls. After Claude has processed the export, Helen gets a download link by email.